The async tools data handling terms on Claude Platform cover any `/v1/messages` request that uses the wait tool or includes a `tool_result` block with `status: "running"`. Async tools let an application report a slow tool call as still running and send its outcome later. Under these terms, the request is eligible for zero data retention (ZDR), with restrictions for Covered Models. A conversation on a message thread is an exception, since threads aren't ZDR eligible. For HIPAA, such a request is not eligible.